Fans of a long-running web serial can ask a companion app about any plot thread, and the app sends all 650,000 words of the story to Claude Opus 4.6 in one request. The developer is testing newer models and expects the story to fit wherever the context window is also 1M tokens.

Equal token limits do not mean equal word capacity. The context window is counted in tokens, and the tokenizer decides how text is split into them. Claude Opus 4.6 came before the current tokenizer, which was introduced with Claude Opus 4.7, so its 1M tokens hold about 750k words. With the current tokenizer, 1M tokens is roughly 555k words, or 2.5M Unicode characters.

By those estimates, the 650,000-word serial fits on Claude Opus 4.6 but is too long for a 1M window on the current tokenizer. Before switching, the developer needs a way to send only part of the story.